**Why Claude Code may start on a different model for different people**

Two people can open Claude Code and find different models selected before either has changed anything. One may have signed in with a Claude Enterprise seat and the other with an API key, or their organizations may have different settings. Those two factors, sign-in method and organization settings, determine the default model. Either person can check the active model, or choose another available one, with the `/model` command.